**Q: Which `handles/*` method do I implement for SEP-2567 state handles? I can't find the handle type in the MCP schema.**

There is nothing to find, because neither exists. Explicit state handles in SEP-2567 (created 2026-03-11) are not a Model Context Protocol change: there is no `handles/*` method, no handle type in the schema and no wire-level concept of a handle. To the protocol, a handle is a string in a tool result and a string in a tool argument, indistinguishable from any other tool data.

You implement one with ordinary tools. A creation tool returns something like `"basket_id": "bsk_a1b2c3"` in its `structuredContent`, and your other tools accept `basket_id` as a regular string argument.